The `/model` picker in Claude Code lists models a user can choose. On Amazon Bedrock, once you have pinned model versions by setting the `ANTHROPIC_DEFAULT_*_MODEL` environment variables to specific model IDs, you can also hide older versions from that picker. Hiding them is an optional extra step that comes after pinning.